Tax season is over, and Graham, a self-employed bookkeeper, plans to cancel Claude Pro until the next busy period. He still has prepaid funds from the weeks when he ran past his plan's limits. He expects either to get that money back or to spend it gradually without a subscription.

Neither will happen. Those funds are usage credits, the pay-as-you-go balance for Pro, Max and Ultra plans, and canceling the subscription triggers no refund. The balance remains on Graham's account, yet it can be spent only while a paid plan is active. He should also check the expiration dates on the Usage page in Settings, since credits bought on or after December 7, 2026 generally expire 12 months after purchase.